Claude, Anthropic's AI model, is available through five interfaces. They are Chat, which is located at claude.ai; Claude for iOS; Claude for Android; Claude Desktop; and the Claude Console / API. Two of the five, Claude for iOS and Claude for Android, are mobile apps. The Claude Console and the API (application programming interface) are counted together as a single entry among the five.